**Which Linux devices can get an offline install of Claude Desktop on 3P**

Ubuntu 22.04 and later releases, on x64 or Arm hardware, are the Linux systems that can take an offline install of Claude Desktop on third-party (3P). A fleet that runs Debian falls outside that support, and an administrator who looks for an RPM won't find one. The file for supported devices is the offline `.deb` package, which is built for networks with no access to `downloads.claude.ai`.